**I assumed Zoom's "List webinars" call is listed under the same scope as fetching one webinar, `webinar:read:webinar`. Is that right?**

No. The granular scopes reference in the Zoom plugin (Anthropic's knowledge-work-plugins repository) gives "List webinars" its own scope, `webinar:read:list_webinars`, along with `webinar:read:list_webinars:admin` and `webinar:read:list_webinars:master`. The `webinar:read:webinar` scope is the one shown for "Get a webinar".

A similar split shows up on the update side. "Update webinar status" is listed under `webinar:update:status`, again with `:admin` and `:master` variants (`webinar:update:status:admin` and `webinar:update:status:master`), and not under `webinar:update:webinar`, which belongs to "Update a webinar".